Before invoking a Claude Code slash command, a developer can inspect the file itself. Is it named with a `.md` extension and placed where expected, for example in `.claude/commands/`? Is the Markdown format right, and is the YAML frontmatter syntactically sound? In testing-strategies.md, a reference of the command-development skill in Anthropic's plugin-dev plugin, these questions about frontmatter syntax, Markdown format, file location and naming make up Level 1, syntax and structure validation.